New video projects that use Kling in the QuickDesign CLI should default to the `kling-3-*` generation, according to the QuickDesign skill. Listing video costs and keeping only the Kling lines sets the family side by side:

```bash
quickdesign cost --category video | grep kling
```

For people whose existing workflows were built on earlier releases, three older versions have been kept: `kling-2.6-pro`, `kling-2.1-pro` and `kling-2.1-standard`.